**Q: So, our chat UI shows the thinking summary live so people know something's happening. After we moved to Claude Opus 5.6 it just sits there for a while and the summary shows up late. Did we break something?**

Late summaries are expected on this model. On Claude Opus 5.6, and on Claude Sonnet 5.6 as well, thinking summaries arrive after the reasoning ends. They can't signal progress while Claude is still thinking, so an app that shows them live should add another progress indicator.

One candidate is thinking titles, a beta feature on Claude 4 and later models. These are short status lines about what Claude is working on, delivered in place of the summary. Set `thinking.display` to `"titles"` on a streaming request with the `thinking-display-titles-2026-12-01` beta header.